TAMKO Building Products linked Claude to its business and plant systems through six enterprise integrations built on MCP, the Model Context Protocol. According to Anthropic's customer story on the roofing manufacturer, those integrations reach SAP, Salesforce, plant historians (the systems that record sensor data from the plants) and 47,000 documents. Access follows the person using Claude: it sees only what that employee can already see.